"If we make the signing key ourselves, it stays with us, right?" A developer at a brewery equipment maker assumed so while planning Claude's link to a parts catalog. The company signs its certificates from one system and doesn't want that key copied into the new deployment.

For an MCP tunnel in Claude Enterprise, the assumption is wrong. Creating the certificate authority (CA) yourself doesn't decide where its key lives:

| Option | Where the CA key is |
| --- | --- |
| Setup token | In the deployment |
| Your own CA | In the deployment |
| Your own server certificate | In your own certificate system |

Keeping the key out of the deployment therefore requires your own server certificate. The equipment maker creates the CA, an Owner adds it in claude.ai, and the team takes on issuing, checking and renewing the certificate for the tunnel stack's proxy.